Ingrid edits documentation for an open-source charting library. On every pull request she types the same request to Claude by hand, and on busy days she forgets. She wants the task to start by itself.

Automation mode of the Claude Code GitHub Action fits. Once the workflow provides a `prompt` input, Claude runs that prompt without waiting for an `@claude` mention:

```yaml
- uses: anthropics/claude-code-action@v1
  with:
    anthropic_api_key: ${{ secrets.ANTHROPIC_API_KEY }}
    prompt: "Check this pull request's docs for typos and post a comment listing them"
```

Two conditions apply. The run is still subject to the checks on who can trigger runs, which look at the actor's write access and reject unlisted bots. Posting also has requirements: Claude can post to the issue or pull request when the prompt directs it to and it has a tool that can post. Ingrid's prompt asks for a comment, so she also has to give Claude such a tool.